All paid plans now include access to Claude inside an Outlook inbox and calendar, and that access is no longer a public beta. The product behind it is Claude for Outlook, an add-in whose move from public beta to general availability Anthropic reported in the Claude changelog. With that release, the full set of four Claude add-ins for Microsoft 365 reached general availability.